A developer building a recipe-suggestion app wraps each Claude call in a try/except block and assumes that any call that doesn't raise an error has produced a finished answer. Some users then see recipes that end halfway through the instructions.

Error handling can't catch that case. Errors indicate failures in processing a request, and a request can succeed while Claude stops early. Every successful Claude Messages API response includes a `stop_reason` field that says why Claude stopped generating. The app should read it to choose among four actions: use the response as-is, continue the conversation, retry, or fall back to another model.

```python
client = anthropic.Anthropic()
response = client.messages.create(
    model="claude-opus-5-6",
    max_tokens=1024,
    messages=[{"role": "user", "content": "Suggest a lentil soup recipe"}],
)
print(response.stop_reason)
```

In this Python SDK example, `end_turn` means a naturally completed response, while `max_tokens` means the output reached the request's limit.